**Only the signing secret of our storage-events endpoint is under our own key. If the key goes down, is the damage partial too?**

A single encrypted value is enough to make the endpoint depend on the key. In the organization webhooks beta on the Claude API, that dependence starts once your default workspace's customer-managed encryption key encrypts `name`, `description`, or the signing secret.

While Anthropic can't use the key, this endpoint loses deliveries of every event type, so its customer-owned storage events fail along with anything else in `enabled_events`. Get and delete requests for the endpoint fail too, and requests usually return a `500`. The undelivered events are dropped and aren't sent later.